An administrator at a small design agency has rerun the Claude Code installer three times on a low-memory Linux server, and each attempt ends with exit code 137. Repeating the command unchanged leaves the memory shortage in place, so something has to change first. There are three fixes:

1. Add swap space, which lends disk space as overflow memory.
2. Close other processes to free memory before installing.
3. Move to a larger instance if that is possible.

After any of them, she runs the installer again with `curl -fsSL https://claude.ai/install.sh | bash`. If she picks the third option, the size to shop for is set by the product's requirement: Claude Code needs at least 4 GB of RAM.